When a pinned marketplace plugin has to stay on its present commit, for instance during a security freeze while an upstream fix-forward is pending, the nightly SHA refresh can be told to leave its `source.sha` alone. The hold lasts until the plugin's name is taken off the list. This differs from exempting a plugin through `sha-exempt`, which covers entries that have no SHA at all. The hold is set with `freeze-shas`, an input of `bump-plugin-shas` in the anthropics/claude-plugins-community repository.